During a brief outage, Nadia's terminal session of Claude Code paused in a dialog and then carried on by itself, while her nightly script that calls `claude -p` failed outright. She maintains the build automation and needs to explain the gap.

Both hit the same condition: her organization's settings have to load before a session can start, and Claude Code couldn't load them. When the message appears in a dialog titled `Claude Code can't start this session yet`, the dialog closes and the session starts as soon as the settings load. In non-interactive mode (running with `-p`) and in background sessions, Claude Code prints the message and exits with status 1 instead. Nadia's script can check for that exit status, and the printed cause tells her whether running the command again will help.